**Q: We point the Claude Office add-ins at Microsoft Foundry and they return 401. Regenerating the key is the fix for that, right?**

Only if you authenticate with a key. Claude for M365 can reach a Foundry resource in two ways, and each has its own remedy for a 401.

With the resource API key, regenerate the key in Azure Portal under Keys and Endpoint.

With keyless sign-in, each user's Microsoft Entra ID token is the credential, so look at the Entra app instead. It needs the Azure Cognitive Services `user_impersonation` permission with admin consent granted, and `entra_scope` must be set to this value:

```
https://cognitiveservices.azure.com/.default
```

Find out which credential path your deployment uses before changing anything.